A capacity monitor for a customer support chatbot lists the Anthropic organization's rate limits and sorts them by kind. Since an SDK upgrade, every limit lands in the monitor's "unknown" bucket, though filtering the request still works.

On API version `2026-10-21`, the default in newer SDK and `ant` CLI releases, the Admin API's rate limit responses return `group.type` and no longer include `group_type`. No error reports the change. It applies to listing organization and workspace rate limits and to setting a workspace's limits.

The `group_type` query parameter is unchanged, which explains why the filter kept working. In the Python SDK the call keeps its shape:

```python
client.beta.organization.rate_limits.list(model=..., group_type=...)
```

The developer leaves the request alone and changes the parsing to read `type` from the nested `group` field. The same edit applies to results from `GET /v1/organizations/workspaces/{id}/rate_limits`.